**Q: We have about 40 machines. Can I say "looks good" once and confirm the whole floor in Claude for Manufacturing?**

No. The `daily-production-report` skill asks for a yes per match or per zone, and a blanket "looks good" confirms only the rows you were shown. "Yes to Cell 1 as shown" covers Cell 1's displayed rows and nothing else. On a drawing with more than about 12 machines, setup goes a zone at a time: Claude shows a zone, takes its yes, saves, and moves on. Unanswered zones stay `proposed` and draw no figures. Where a label could match two assets, such as `Puma 3` against `DOOSAN-PUMA-03` and `DOOSAN-PUMA-07`, Claude proposes none and asks which one is meant.